The bill for testing a concert-venue ticketing assistant came in higher than its number of scored cases would suggest. The developer knows that her harness retries transient Claude API errors with backoff, but nothing in her results says how often it did.

Recording the attempt count on every result row closes the gap. The comparison of attempts run versus attempts scored then shows up in the data itself, not just on the bill.

The same column cleans up timing. With the count stored, retries can be excluded from latency: the model-latency figure should cover the final successful request only, with client-side retries and backoff sleeps left out. Otherwise whichever variant hit more transient errors looks slower. Total wall-clock time can still be recorded separately if she finds it useful.